**`inline-tools-2026-09-15` supplements an MCP header**

`inline-tools-2026-09-15` is sent in addition to an MCP connector beta header, not in place of one. Together with `mcp-client-2026-09-15` or `mcp-client-2026-11-21`, the two headers that support pinned tool lists, it allows a Model Context Protocol (MCP) server to be added partway through a Messages API conversation. Over HTTP, both beta names share one header:

```
anthropic-beta: mcp-client-2026-11-21,inline-tools-2026-09-15
```